The office manager at a small print shop drafts a monthly results email that begins with a paragraph of greetings and background. The owner keeps replying with one question: how much did we make? The P&L (profit-and-loss) narrative example in the month-end-prep skill of Anthropic's Small Business plugin addresses this. The first point in its list of what makes the narrative work is that it "Opens with the headline number, not a preamble."

The sample, written for a candle maker's March 2024 results, begins in bold: "March came in at USD 4,150 net — your best month yet, up 34% from February." Net income and its change from the prior month come in the first sentence, and the detail on revenue, margin and expenses comes afterward. Following that pattern, the office manager would cut the introduction and start with the shop's net figure and its movement.